**Commands and agents in a Claude plugin**

Commands and agents are two components that a Claude plugin, the package that brings a product or workflow into Claude, can include. A command is a named action. An agent is a specialist that Claude can delegate to. They can be packaged alongside an MCP connector, skills or an MCP App, in whatever combination the integration needs.